Permanently removing a user's chat, file, project, or code artifact through the Claude Compliance API requires a Compliance Access Key that was created with deletion rights. The three read scopes do not provide them. The scope that covers those four kinds of content is `delete:compliance_user_data`, available on keys for organizations that are part of a Claude Enterprise tenant.